Position 0 of a rendered Claude API prompt belongs to the tool definitions in `tools`. Since prompt caching is a prefix match, three kinds of change there invalidate the whole cache: adding a tool, removing a tool and reordering the list. An application with modes therefore keeps a single tool set. It can give Claude a tool that records each mode transition, or state the mode in message content, as in this user turn:

```json
{"role": "user", "content": "Mode: review. Check the draft for errors."}
```